**Enforcing allow or deny for Bash commands in Claude Code**

Enforcing that a Bash command is allowed or denied in Claude Code is a job for the permission system, not for a hook. Hook filtering is only best-effort, and two cases show it. Input that can't be divided into subcommands causes the hook to run with its pattern unapplied. Commands holding `$()`, backticks, or `$VAR` set off hooks whose pattern goes beyond the command name, so `echo $(date)` runs a hook filtered on `Bash(git push *)`. Both behaviors belong to the `if` field of a hook handler.